Files written during one exchange may be needed in the next, and so may the conversation that produced them. A task can also stretch over minutes or hours, calling tools many times before finishing. Persistent filesystems, conversation history across interactions and long-running execution are needs that point to one Anthropic product: Claude Managed Agents, the beta harness with stateful sessions that runs in managed infrastructure.